**Making a review hold up in calibration and show progress**

A performance review has to survive calibration, and it should show how an engineer has developed since last time. When Claude Cowork drafts the review, the prompt can secure both. For defensibility, the manager requires a link to evidence behind each claim. For a view that extends beyond the current quarter, the manager tells Cowork to use the growth areas named in the person's previous review.